**Q: Which Secret holds the server certificate for a Helm-installed Claude Enterprise MCP tunnel? Also, my pods are sitting in `Init`, so what about the reload check?**

It's the `tunnel-tls` Secret, the one that `serverCertSecret` names. When renewing your own certificate, update it from the directory that holds the new `tls.crt` and `tls.key`:

```bash
kubectl -n mcp-tunnel create secret generic tunnel-tls \
  --from-file=tls.crt --from-file=tls.key --dry-run=client -o yaml |
  kubectl -n mcp-tunnel patch secret tunnel-tls --patch-file /dev/stdin
```

An install with another install name uses that name in place of `mcp-tunnel`.

For pods in `Init`, delete them so that they restart, and skip the `mcp-proxy` log check. Otherwise, that log shows `TLS certificate reloaded` within 2 minutes of writing the files.